**Design note: data handling for an agent that uses async tools**

This note covers an agent on the Messages API that runs long builds as async tool calls. The application answers each slow call with a `tool_result` block carrying `status: "running"`, lists the wait tool in `tools`, and sends the build outcome in a later message. The wait tool is what Claude calls when it needs a result before it can continue. The data handling terms below apply to `/v1/messages` requests that contain the wait tool or `status: "running"` tool results.

**Zero data retention.** Async tools are eligible for zero data retention (ZDR), subject to the restrictions that apply to Covered Models. When no message thread is involved, the feature adds no storage of its own. The application tracks which calls are running, and the API reads a call's state only from the conversation.

**Message threads.** Putting the conversation on a message thread changes the answer, because threads aren't ZDR eligible. The thread's own retention then governs the whole conversation, and tool calls that are still running fall under it too. Async tools being eligible doesn't exempt the running calls from the thread's retention.

**HIPAA.** This status is separate from ZDR and comes out differently: async tools are not HIPAA eligible.

| Setup | Retention | HIPAA |
| --- | --- | --- |
| Async tools, no message thread | ZDR eligible, with Covered Models restrictions; no added storage | Not eligible |
| Async tools on a message thread | Thread's retention covers everything, running calls included | Not eligible |